**The Configure page in Claude Tag**

Claude Tag is Claude working inside Slack, where people tag `@Claude` to hand it tasks. Each channel has a Configure page, which is where you tailor how Claude behaves in that one channel.

There are two ways to reach it. Any reply that Claude posts in a channel has a footer, and the **Configure** link in that footer opens the page for that channel. The other route is a command that you send in the channel:

```text
@Claude !configure
```

Claude answers with a link, and that link leads to the same page as the footer link.

Although you start from Slack, the page itself is on claude.ai. Editing it therefore requires you to be signed in to your Claude organization. Signing in is not always enough, because an admin can restrict editing, which makes the page read-only for members.

One of the page's controls is the **Channel instructions** field. It holds standing guidance, meaning text that Claude reads in every new session in the channel, so nobody has to repeat it in each request. Four kinds of content belong there:

- what the channel is for
- the conventions that the channel follows
- the tone that Claude's replies should take
- anything Claude should do or avoid in that channel

A team with a `#product-feedback` channel, for example, might write that the channel collects customer comments, that replies should be brief, and that each summary should group comments by product area.